A well-formed payload is no protection against a 400 from Mythos 5, 5.1 or 5.2 or Fable 5, 5.1 or 5.2 when retention is set too short. These models need the organization or workspace to retain data for 30 days; a shorter period, or zero data retention (ZDR) without Anthropic's express authorization, blocks every call. Rewriting the body changes nothing, so the retention setting is the thing to check. The Claude API reports the problem as `400 invalid_request_error`: "In order to access this model, your organization or workspace must have data retention enabled."